The sample Northwind Media Network ad policy in Anthropic's claude-cookbooks content moderation example separates outright rejection from flagging for manual or legal review. Clause 2.1 covers superlatives and absolutes such as "#1", "best", "guaranteed" and "miracle": creatives using them are flagged for manual review rather than rejected, because their substantiation can't be verified at review time. Clause 2.2 sends comparative ads that name or show a competitor brand to legal review. Clause 3.1 rejects creatives with high text coverage and only flags medium coverage.